Letting Claude run Ruby tools automatically starts with an instance of your tool class, such as `Adder.new` for a class that inherits from `Anthropic::BaseTool`. Pass that instance in `tools`, and the execution loop is managed for you while you print messages with `each_message`. The Anthropic Ruby SDK method responsible is `tool_runner`, found under `anthropic.beta.messages`.

```ruby
anthropic = Anthropic::Client.new

class SumInput < Anthropic::BaseModel
  required :lhs, Float
  required :rhs, Float
end

class Adder < Anthropic::BaseTool
  input_schema SumInput

  def call(expr)
    expr.lhs + expr.rhs
  end
end

anthropic.beta.messages.tool_runner(
  model: Anthropic::Model::CLAUDE_OPUS_5_6,
  max_tokens: 1024,
  messages: [{role: "user", content: "What's 248 + 391?"}],
  tools: [Adder.new]
).each_message { |message| puts message.content }
```